A volunteer building a shift scheduler for a food pantry has just claimed the monthly API credits that come with her Claude Max plan. Her Claude Console organization holds nothing else. She starts a Claude Code session through that organization to refactor the scheduler, and it displays:

```text
Credit balance too low · Add funds: https://platform.claude.com/spending/billing
```

Her credits haven't vanished. API credits included with Max, Ultra, and Team plans cover the Claude API, Claude Managed Agents, the Claude Agent SDK, and the playground in the Console, but they don't cover Claude Code. When an organization holds only these credits and sends a request outside their coverage, such as a Claude Code session, this is the message Claude Code shows. The link leads to the Console Billing page, where she can purchase credits. The scheduler's own Claude API calls still draw on the included balance.